The scope of Claude Tag read-only mode has two parts. In terms of where, it covers manual changes to Claude Tag in claude.ai and also in Slack. In terms of who sets it, it is an organization setting that an organization owner turns on in claude.ai. The mode belongs to the Claude Tag API, a beta that only Claude Enterprise organizations can use, and it refuses most manual changes while leaving some exceptions.